**Keeping everything Claude sends back when tools are in play (Python)**

Returning only the text of a response drops whatever else Claude included, and with tools enabled that can be a tool use block asking the application to run a function. A Python application using Claude on Google Cloud's Vertex AI keeps this information by passing the complete response object on to the calling code. The place to make the change is the application's `chat` helper, which hands back the whole message from `client.messages.create`.

```python
def chat(messages, tools=None):
    params = {"model": model, "max_tokens": 1000, "messages": messages}
    if tools:
        params["tools"] = tools
    message = client.messages.create(**params)
    return message
```